Six thinking steps have piled up in a session of a food-truck menu-costing agent on Claude Haiku 5.5, and the developer wants to resend fewer of them. Three plans are on the table: keep steps 3 to 6, keep steps 2 to 4, or keep steps 1, 2, 5 and 6.

Preserved thinking, the Claude API's validation of replayed `thinking` blocks, accepts kept blocks that form one contiguous window of the original sequence. Dropping from the front, the back or both is fine, so the first two plans pass.

The third plan leaves a gap in the middle, and the block after the gap, step 5, fails. Reordering blocks fails the same way. The `prefix_diff.py` script reports either fault as `CHAIN-BREAK`. This allowance concerns the thinking blocks alone; removing or rewriting the surrounding messages still counts as an edit.